**Q: I came across something called Passport & ID Photo in the Claude marketplace. What does it do, and will it alter my face?**

Passport & ID Photo is a plugin listed in the Claude marketplace at claude.com/marketplace/plugins/passport-id-photo. According to its listing, it makes a passport photo or an ID photo, and its starting point is a photo that is in your MegaScenes library. As for your face, the listing states: "The face is not retouched." The plugin's changes to the picture concern the background, the crop and the size, while the face in the finished passport or ID photo is left without retouching.